Suppose a conversation on the Claude API begins with three cached tools and the model needs a fourth a few turns later. Modifying the tool definitions would invalidate the whole prompt cache. Discovery through tool search avoids this: the fourth tool was never part of the system-prompt prefix, and its definition enters the conversation history as a `tool_reference` block, leaving the cache hit intact across turns. The setting that keeps the tool out of the prefix is `defer_loading`.